# Where Claude Code Action Pushes: Four Cases Compared

Claude Code Action (GitHub repository anthropics/claude-code-action) lets Claude answer questions and implement code changes on GitHub issues and pull requests (PRs). The branch that receives Claude's commits depends on where the action was triggered.

| Triggered on | Branch that receives the commits |
|---|---|
| An issue | A new branch, always created for the work |
| An open PR | The existing PR branch, always pushed to directly |
| A closed PR | A new branch, since the original is no longer active |
| A PR from a fork | A `pr-N` branch in your own repository |

One default rule limits pushing in all four cases: Claude can push only to the branch it was set up on. An issue and a closed PR are alike in getting a fresh branch, while an open PR keeps the branch it already has.

The fork case differs from the others in three ways. It requires `allow_fork_prs` to be set to `true`. The fork's own branch is not updated, because the commits go to the `pr-N` branch in your repository. It also carries a warning from the documentation, which says to keep that `pr-N` branch out of CI that holds secrets.

When Claude prepares a pull request, it creates commits on a branch and then links back to a prefilled PR creation page.